Once a local Model Context Protocol (MCP) server is in a container, two things remain to restrict: which system calls it can make and which resources it can reach. The first restriction comes from a seccomp profile, and the second from a Linux security module, with AppArmor and SELinux as examples. Turning on the distribution's defaults is frequently enough for both. For still stronger separation, move the server to a microVM or a separate user account, and add network controls so that the little data visible inside the sandbox cannot be sent out.